Harvest forecasts at an apple orchard cooperative come from an agent that runs each morning on a schedule. The developer has written a better agent and plans to remove the old one today, then reconnect the morning run tomorrow.

That order would lose the run. With the Anthropic Terraform provider, `terraform destroy` on an `anthropic_beta_agent`, the beta resource for an agent in Claude Managed Agents, archives the agent permanently. Its deployments are archived with it, and the morning schedule lives in one of them, an `anthropic_beta_deployment`. There is no undoing the archive.

She needs to reverse the steps: create the new agent, move the deployment to it, and only then destroy the old agent. Some of the provider's resources also have deletion protection, which is on by default. While it's on, `terraform destroy` stops with an error instead.